**Quicker Slack replies and clearer reasons for a block**

Searching Slack, reading a thread and finding people are read-only lookups that Claude used to perform in sequence; running several simultaneously now shortens the time to a reply. Separately, a blocked action comes with its cause identified as one of three: missing access, a permission check, or Claude's own choice to confirm first. The Claude Code 2.1.268 changelog records both under Claude Tag.